**Shortest possible way to turn on sandboxed code running for Claude in Python?**

Add one entry to the `tools` array of your Claude API request. It declares the code execution tool, which lets Claude run code in a secure, sandboxed container:

```python
tools = [{"type": "code_execution_20260120", "name": "code_execution"}]
messages = [{"role": "user", "content": "Compute the first 30 Fibonacci numbers."}]

response = client.messages.create(
    model="claude-opus-5-6", max_tokens=16000, messages=messages, tools=tools
)
```

The entry has just two fields, `type` and `name`. A tool you define yourself needs a JSON Schema describing its inputs, but this one takes no schema at all. After it is declared, Claude handles the rest, and the code runs on Anthropic's infrastructure instead of in your own process.